**Timeline of a Run: prior-auth-review-skill**

The prior-auth-review-skill in Anthropic's anthropics/healthcare repository takes a prior authorization (PA) request through two subskills. A run unfolds in this order.

**At bootup.** Claude is told not to load everything at once. The SKILL.md puts it in capitals: "ONLY REVIEW THE SUBSKILL FILES WHEN THEY ARE NEEDED, DONT PRE-READ THE WHOLE SKILL ON BOOTUP".

**First.** The skill looks for an incomplete request and auto-resumes it if it finds one.

**Second.** It collects the details of the PA request.

**Third.** Subskill 1, Intake & Assessment, validates the data, extracts the clinical information and assesses medical necessity. As calls go out to the skill's MCP (Model Context Protocol) connectors, the user sees a notification before and after each one: provider verification via NPI, diagnosis code validation via ICD-10, and policy search via CMS Coverage. Validation of CPT/HCPCS procedure codes via the CMS Fee Schedule is announced the same way, beginning with "Validating procedure codes via CMS Fee Schedule...".

**Fourth.** Subskill 2, Decision & Notification, generates the authorization decision and the provider notification.

**Last.** The skill outputs the Authorization Decision Package.

Progress is kept in waypoint files, one per subskill. `waypoints/assessment.json` contains the consolidated output of Subskill 1, and `waypoints/decision.json` contains the final decision that Subskill 2 produced.